A freelance developer has been hired to move an old payroll program to a newer language. Reading about the tool she plans to use, she learns that it reports back on its own use, and she wonders what those reports contain and why they exist.

The tool is the Code Modernization plugin for Claude Code, installed with `/plugin install code-modernization@claude-plugins-official`. Its README explains the purpose: the plugin counts how it is used so that the next version can be better. What leaves her machine is whole numbers only. Code is never sent, and neither are file names, system names, paths, prompts or anything she typed. A report can hold how many business rules were found or how many modules were built, each as an integer, but not the payroll source or the label she chose for the system.